Chunk, CircleCI's Claude-based agent, was built as a response to maintenance backlogs. At CircleCI's customers, test optimization, build fixes and pipeline improvements pile up while teams concentrate on shipping new features. CircleCI sees the problem intensifying as AI tools generate code faster than teams can maintain it. The company's goal was an autonomous agent that could pick up routine maintenance and validate its own fixes before a human ever sees them.